**What happens end to end when I use citations with Claude?**

*Could someone walk me through the flow, and tell me what kinds of documents I can feed it?*

Citations on the Claude API run in three stages:

1. **You provide documents and enable citations.** Three formats are supported: PDFs, plain text, and custom content documents, which are lists of content blocks you supply. Set `citations.enabled=true` on each.
2. **The API processes the documents.** Their contents are chunked, meaning divided into the smallest units that a citation can refer to.
3. **Claude responds with citations.** The answer's text blocks can carry claims together with citations that reference specific locations in your documents.

The format you choose in the first stage determines both how chunking is done and how locations are reported.